The `axt-verify` state file, passed with `--state`, holds the saved checkpoint and progress for verifying an Access Transparency log (beta). It should not be handed to an earlier release after a newer release has saved it. The earlier release would report every event that was waiting for a checkpoint as a verification failure. If going back is a possibility, copy the state file before the newer release runs for the first time, and give that copy to the earlier release.